Kenji's team has deployed an MCP server at a web address, and each request has to carry a header naming the customer tenant. Until now he has tested only servers that start locally from a command, and he wonders how to point a tester at a URL instead.

The MCP Inspector connects to remote servers over HTTP or SSE. The `--server-url` flag gives the address, `--transport` names the transport, and `--header` adds a header when the server needs one:

```bash
mcp-inspector --server-url https://api.example.com/mcp --transport http \
  --header "X-Tenant: acme"
```

For such servers `--transport` accepts `http`, which means Streamable HTTP, and `sse`. Kenji's deployment speaks Streamable HTTP, so he passes `http`; for a server that uses SSE he would write `--transport sse`. The `--header` flag is optional and can be dropped when a server expects no custom header.